Before a session on her project's weak points, an immunology PhD candidate wonders what she should have ready to say. Phase 1 of the Risk Assessment and Assumption Analysis skill in Anthropic's Bio-Research plugin, called Extract Project Assumptions, is allotted 10-15 minutes and tells Claude to gather three kinds of information. The first is the project summary from Skill 1: the biological question, the technical approach and what is novel about it. The second is the project horizon, which covers how long the project is expected to take in months or years and the user's role, such as graduate student, postdoc, PI or startup founder. The third is the initial risk sense: what keeps the user up at night about the project, and what the scariest assumption is. She can prepare answers on each of these points.